**400 error when disabling thinking on Claude Opus 5.6**

*I moved my TypeScript app to `claude-opus-5-6` and the Claude API now answers 400. I had thinking set to `disabled`, so I tried giving it `budget_tokens` instead, and got a 400 again. What am I missing?*

Both settings are rejected on that model. Claude Opus 5.6, Claude Sonnet 5.6 and Claude Opus 5.5 accept only adaptive thinking. Setting thinking to `disabled` returns a 400 error, and so does passing `budget_tokens`, which is part of the `thinking: {type: "enabled", budget_tokens: N}` form used on older models.

You have two fixes. Remove the `thinking` parameter, which gives adaptive thinking on these three models, or state it explicitly:

```typescript
const stream = client.messages.stream({
  model: "claude-opus-5-6",
  max_tokens: 64000,
  thinking: { type: "adaptive" },
  messages: [{ role: "user", content: "Analyze this problem" }],
});
```